**Do I need a paid Wolfram account for the Claude Cookbook example?**

*I assumed Wolfram Alpha access costs money, so I skipped the Claude Cookbook recipe that uses it as a tool. Was I wrong?*

The recipe, published April 3, 2024, requires a Wolfram Alpha App ID, and it states that you can sign up and create a new App ID for the project for free. The Python code keeps that identifier in a constant:

```python
# Replace 'YOUR_APP_ID' with your actual Wolfram Alpha AppID
WOLFRAM_APP_ID = "YOUR_APP_ID"
```

`YOUR_APP_ID` is only a placeholder, so swap in your real AppID before running anything. The value is later sent as the `appid` parameter on each request to the Wolfram Alpha LLM API, the service that computes the answers Claude relies on.